**The SDK message thread helper across languages**

The message thread helper is an object in Anthropic's SDKs that manages a message thread, the beta Claude Messages API feature that keeps a conversation on the server for a short time. It behaves the same in C#, Go, Java, PHP and Ruby as it does in Python and TypeScript. Sending a turn is its basic operation. It also offers streaming a turn, `append`, `update`, `fork`, `params`, a tool runner on the thread, and structured output. Only SDK releases that ship the helper have it, such as Python `anthropic` 2.2.0 or later.